Before a clinic's front-desk team adds a new tool to Claude, the office's IT administrator likes to note down which outside service it talks to. The team wants to read its chatbot's conversations from Claude, and he asks a simple question: what address does this thing reach?

For the Palmate plugin in the Claude marketplace, the answer is `api.palmate.ai`. The plugin includes a connector, the component that links Claude to an outside service, and that connector is itself named Palmate. Its entry under "What's included" reads "Connects to api.palmate.ai". The administrator can record that hostname for the connector. The same plugin also contains a skill named `palmate` and two commands, `/change-request` and `/request-status`, which are listed as separate items from the connector.